**`survey_type` and `response` on `claude_code.feedback_survey`**

`survey_type` and `response` are attributes of `claude_code.feedback_survey`, the OpenTelemetry event Claude Code logs when a session quality survey is shown or answered. `survey_type` says which survey produced the event, and the value `"session"` refers to the "How is Claude doing?" rating prompt. `response` holds the user's selection on `responded` events.